A tech lead named Marcus is deciding which plugin skills to recommend to new hires, and he wants to know exactly when the one for daily status updates applies.

The description of the `standup` skill in Anthropic's Engineering plugin (knowledge-work-plugins repository) lists four occasions: preparing for daily standup, summarizing yesterday's commits and PRs (pull requests) and ticket moves, formatting work into yesterday/today/blockers, and structuring a few rough notes into a shareable update. The last case means that a new hire with only scribbled notes can still use it. The skill's frontmatter also carries an argument hint, which shows what can follow the command:

```yaml
name: standup
argument-hint: "[yesterday | today | blockers]"
```

Marcus tells his team that the three words in the hint match the three parts of the update that the skill produces.